An elevator maintenance firm's script pushes fresh certificate files to both backup machines for Claude's fault-log tools at the same moment, swaps them in with `mv`, and exits. A reviewer asks whether anything is missing.

Several things are. On Docker Compose hosts added to a Claude Enterprise MCP (Model Context Protocol) tunnel, a running proxy doesn't see a file that `mv` or `install` replaced. The update also goes to one added host at a time, after each renewal or new certificate authority (CA).

For each added host in turn, the script should:

1. Copy `data/tls.crt` and `data/tls.key` from the first host, the one set up first.
2. Give both files owner `65532` and mode `0600`, and delete any transfer copy.
3. Create both containers again so that the new files load.